**Q: Stuck on the hard branch of a case split. Does math-olympiad offer a checklist?**

It offers three questions. Step 5b of the math-olympiad skill in anthropics/claude-plugins-official deals with proofs where one case proves easily and the other, called case B, resists. The questions are phrased for a problem about a function f constrained by a governing equation:

- What does case B's hypothesis imply about f at other inputs?
- Is there a different pair (a,b) to plug into the governing equation?
- Are you proving too much?

The skill explains the third question by noting that a cleaner contradiction needs less machinery. The step as a whole advises looking for a route that makes the split disappear before grinding through the hard case.